An Amazon Bedrock application that keeps its requests inside one geography does so with that geography's prefix on the model ID. Carrying the same prefix over to Claude Sonnet 5.6 is not guaranteed to work, because the model might not accept it; the list of prefixes it takes should be reviewed ahead of the switch. The standard ID, `global.anthropic.claude-sonnet-5-6`, behaves differently: it allows AWS to send requests anywhere in the world, and the part responsible is the `global` prefix.